**Why is Pydantic's `ge` keyword sometimes accepted and sometimes a 400?**

*In my Python project, a few schema keywords like `ge` and `example` seem to fail randomly with Claude structured outputs. Is there a pattern?*

Placement decides it. A small set of nonstandard keywords triggers a 400 error only when it sits on an object or next to `anyOf` or `$ref`:

- `example`
- Pydantic's `ge`, `gt`, `le` and `lt`
- Pydantic's `multiple_of`, `max_digits` and `decimal_places`

Anywhere else, the Claude API accepts these keywords without enforcing them. A `ge` on a plain integer field passes, but it sets no lower bound on the returned value, so validate the number in your own code. Some rules differ on Claude 5.5 and earlier models.